Some steps in an agent's run are hard and others are simple, so the right amount of reasoning varies from request to request. On Claude 4.6 and later models and Claude Mythos Preview, the model can make that judgment itself, thinking more when a query is complex or when the effort level is higher. For multistep tool use, complex coding, and long-horizon agent loops, this is the mode to choose. In the Claude API it is called adaptive thinking, and it is requested with `thinking: {type: "adaptive"}`.